`app/api/stream/[id]/route.ts` is the stream route (TODO 5) of Anthropic's Deal Desk workshop, bridging Claude Managed Agents events to the `EventSource` that the chat panel opens. It combines `client.beta.sessions.events.list()` for history with `.stream()` for live events. The order is: open the live tail first, backfill from history, write `READY`, then tail. `lib/sse.ts` handles the server-sent events (SSE) protocol and deduplication, leaving the loop to the participant. Per-thread streams for sub-agent tabs have the same shape and sit in `stream/[id]/thread/[threadId]`.